**Troubleshooting refused tool registrations under sec-default**

These questions concern Claude Code's sec-default mod and `tool.register` calls from the `user` tier, the part of the hook chain where a person's installed plugins run.

**The plugin's name isn't identical to anything in policy. Why was it refused?**
Names are compared folded. Characters other than letters, digits, `-` and `_` turn into `_`, the name is lower-cased, and each run of `-` and `_` collapses to one `_`. A different case or separator still matches, as does a plugin name and tool name that together spell the organization's server. A tool whose own name folds to nothing is refused too.

**Which plugin names are reserved?**
Names that read as a plugin the organization seats itself: through `prependPlugins`, `appendPlugins`, or an id managed `enabledPlugins` turns on by `true` or a version list. MCP servers declared in those plugins' manifests count as well, under the spelling `mcp__plugin_<plugin>_<server>__`.

**Does this disconnect a plugin's own MCP servers?**
No. The engine connects them from the manifest, without `tool.register`.

**Why is the organization's own plugin treated as `user` tier?**
The README gives three causes: a remote-marketplace copy (git, GitHub, npm) that fails to prove against its install record and that no list names, a marketplace that managed settings don't declare, or a version list turning the plugin on. Only an id match in managed `enabledPlugins` lets it keep its tools.

**What if `managed-mcp.json` is damaged?**
A file that is present but can't be read whole is marked `managedMcpServersUnreadable`, and such registrations are refused while the mark stands. Plugins still load. A mere warning about a server that loads is not a failure.